AWS credentials are what the Anthropic Terraform provider signs requests with on Claude Managed Agents on Amazon Bedrock (`platform = "bedrock"`). They come from the default AWS credential provider chain, or from the profile that `aws_profile` names, and they must belong to the account in `aws_account_id`. An Amazon Bedrock API key can't replace them, because Claude Managed Agents doesn't accept one. The provider stops when `AWS_BEARER_TOKEN_BEDROCK` is set, so clear it first:

```bash
unset AWS_BEARER_TOKEN_BEDROCK
```